**The Elixir LS plugin for Claude Code**

Elixir LS is a plugin listed in the Claude marketplace under the identifier elixir-ls-lsp. Its job is to connect Claude Code to ElixirLS, a language server for Elixir, so that Claude Code has code intelligence and diagnostics when it works on Elixir projects. The two names are close and worth keeping apart: Elixir LS is the plugin, and ElixirLS is the language server that the plugin integrates. A language server, in this setting, is the program that analyzes the code and supplies the results to the tool a developer is using.

ElixirLS is not exclusive to Claude Code. It is the same language server used by popular editors such as VS Code and Neovim, so a developer who relies on ElixirLS in one of those editors has already met the component behind the plugin.

Three capabilities become available to Claude Code while the plugin is enabled, all of them powered by ElixirLS:

1. Real-time compiler diagnostics
2. Code navigation
3. Language-aware analysis

The marketplace listing draws a conclusion from these capabilities. It says they mean more accurate code suggestions, better error detection and a richer understanding of Elixir and Phoenix codebases. Those three benefits are the listing's own description of the outcome, and it presents them as following from Claude Code's access to the diagnostics, navigation and analysis that ElixirLS provides.